The support lead at a small-business invoicing app asks an engineer a simple question: once we remove a departed customer's record on Claude Platform, is everything about them gone? The engineer assumed yes and was about to close the ticket.

The accurate answer is narrower. The record here is a user profile, the per-customer object whose `uprof_` ID travels with Claude API requests. Calling `DELETE /v1/user_profiles/{id}` removes the profile and the details the invoicing app supplied, such as `name`, `external_user_details`, and `metadata`. Two categories of data stay. First, Anthropic keeps its trust and safety records about that user profile ID. Second, the app's workspaces remain, along with the data stored in them, such as files and message batch results.

Invoices uploaded as files in a workspace therefore survive the profile delete, and the engineer should treat their removal as a separate task.